**Someone on my team figures Claude Fable 5.2 must have a bigger window than the Opus models, given what it costs. True?**

No. Claude Fable 5.2 has a 1M-token context window and a 128K-token maximum output on the synchronous Messages API, the same limits as Claude Opus 5.6 and Claude Opus 4.7. Its base price is indeed higher, at $8 per million input tokens and $40 per million output tokens, against $4 / $20 for Claude Opus 5.6.

On the other specs, Claude Fable 5.2 has adaptive thinking that is always on, meaning the model decides how much to think, steered by effort. The effort parameter defaults to `high` on the Claude API, and its reliable knowledge cutoff is June 2026.